**Q: I came across something called "What If the Detective Built This" on claude.com. What is it, and who made it?**

"What If the Detective Built This" is a plugin listed in the Claude marketplace on claude.com, where the listing credits it to an author named Lex. Its stated purpose is to find out what actually happened before anyone acts. The emphasis is on order: the facts get established first, and a decision such as approving a payment or acting on a claim comes afterward. The listing page has an "Add to Claude" button, and it shows one included skill, named what-if-the-detective-built-this.